A bicycle retailer runs a Claude-powered chat assistant on its storefront. To get realistic test cases, a developer plans to export last month's live conversations into a file, commit it alongside the test script, and tidy up the contents later.

The order needs to change. Those conversations would be the inputs of an eval, the set of examples that get run through the Claude application and graded. When eval inputs come from production traffic, the questions about data retention and PII (personally identifiable information) are not optional, and they must be settled before the data is pulled. Asking after the input file is committed is too late. So the developer raises both questions with the owner of the assistant first, gets answers, and only then exports the conversations and builds the input set.